**When Plugins API metadata does not match `plugin.json`**

A mismatch between a plugin's own `plugin.json` and what the Claude Enterprise Plugins API returns can be expected for plugins synchronized from Git. Such a plugin is listed in the marketplace's plugin file, `marketplace.json`, and its entry there determines `name` and may also supply `displayName`, `description`, and `version`. Ordinarily all four are declared in the plugin's manifest. If the display name, description, or version is not declared at all, the API returns `null` for the corresponding field on the plugin object: `display_name`, `description`, or `manifest_version`.